**Asking who a feature is for**

During a code review, Lukas finds that a junior colleague has put every feature of their travel-planning server into one category. A currency calculation, the destination list for a dropdown and a ready-made "plan my weekend" routine are all built the same way. He needs a short explanation of why they should be split.

In the Model Context Protocol (MCP), each of the three core primitives serves a different part of the application ecosystem. Tools serve the model. Resources serve the app. Prompts serve the users.

Lukas asks his colleague to name the beneficiary of each feature. Claude needs the currency calculation to finish a task, so it belongs in a tool. The app needs the destination list for its interface, so it is a resource. Travelers launch the weekend routine themselves, so it is a prompt.